**Our team hates writing API docs by hand. How would a draft-and-check agent loop handle it, and how many rounds would it take?**

Anthropic's "Building Effective AI Agents" guide uses a hypothetical API documentation creator to illustrate the evaluator-optimizer pattern, in which one agent generates and another evaluates. The development team submits its API codebase. A generator agent analyzes it and drafts documentation with endpoint descriptions, parameters, examples and authentication requirements. A technical evaluator agent then validates the draft against the actual code, checking parameter types, endpoint coverage and example correctness. The generator incorporates the feedback and keeps refining until all criteria are met. According to the guide, this process typically runs 2-4 cycles.